**How do I exclude a few hosts from the proxy in Claude Code? Commas or spaces between them?**

Either separator works. Put the hosts in the `NO_PROXY` environment variable, which tells Claude Code which requests should bypass the proxy. These two lines express the same list:

```bash
# space-separated format
export NO_PROXY="localhost 192.168.1.1 example.com .example.com"
# comma-separated format
export NO_PROXY="localhost,192.168.1.1,example.com,.example.com"
```

If you want every request to skip the proxy, use a single asterisk as the value:

```bash
export NO_PROXY="*"
```

Export `NO_PROXY` before you launch Claude Code. A running session doesn't notice later changes to your shell environment, so an edited list takes effect at the next launch.